Before rolling out an update to forty developers, Marcus, a platform engineer, wants to know whether the model his team gets automatically comes with different conditions than before. In Claude Code 2.1.354 it can. That release changed the default Opus to one that requires data retention. The changelog gives one exception: the requirement is qualified by "unless your organization is confirmed for zero data retention with it", so the confirmation has to cover that particular model.

Marcus can also avoid the switch. Setting the variable `ANTHROPIC_DEFAULT_OPUS_MODEL` is the way that Claude Code's changelog gives to stay on Opus 5.5, rather than take the new default Opus that 2.1.354 brought in.